Used to sending the model name and instructions with every request, a developer of a climbing-gym app looks for where they go in the call that starts a run of his Claude agent.

In the minimal PHP flow for Claude Managed Agents they are given once, earlier, to a reusable and versioned agent. The session only points at that agent and at an environment:

```php
$agent = $client->beta->agents->create(
    name: 'Coding Assistant',
    model: 'claude-opus-5-6',
    system: 'You are a helpful coding assistant.',
    tools: $tools, // the toolset entries
);

$session = $client->beta->sessions->create(
    agent: $agent->id,
    environmentID: $environment->id,
);
```

The create call belongs in setup and stays out of the request path: store the agent ID and pass it to each new session. When one session needs a different model, system prompt or tools, the `agent_with_overrides` form of `agent` overrides them for that session only.